**Expiry of the Claude data export link**

The Claude data export download link expires 24 hours after it is created, and it may work only once. For both reasons the file should be downloaded right away. When a link has expired, the user can get a new one by repeating the export process. The exception is a link that was emailed because the user's personal account closed, since that export cannot be repeated.